# Before and after: rewriting one deferred tool for Claude's tool search

Claude's tool search tool, used through the Messages API, looks through tool names, descriptions, argument names and argument descriptions, then loads matching tools into context. Tools marked `defer_loading: true` are reached through such a search, so their wording matters.

**Before**

```json
{
  "name": "mk_item",
  "description": "Makes an item",
  "input_schema": { "type": "object" },
  "defer_loading": true
}
```

**After**

```json
{
  "name": "github_create_issue",
  "description": "Create a GitHub issue to report a bug, request a feature, or track a task",
  "input_schema": { "type": "object" },
  "defer_loading": true
}
```

**The name.** `mk_item` says nothing about the service or the action. The new name is descriptive and begins with a service prefix. When all GitHub tools start with `github_` and all Slack tools with `slack_`, one search matches the entire group. A resource name works as a prefix too, provided the scheme is consistent.

**The description.** People who use this app say "report a bug" or "request a feature", so those keywords now appear in the text. Descriptions should be clear and should echo the way users phrase their tasks.

**The search side.** Search input has a ceiling: a regex pattern may hold at most 200 characters and a BM25 query at most 500. A regex pattern over its limit produces the error code `invalid_tool_input` inside a 200 response. A shared prefix like `github_` fits easily within either ceiling.

**The system prompt.** The rewrite also adds a section describing the available tool categories, such as "You can search for tools to interact with Slack, GitHub, and Jira."

**Afterwards.** The developer monitors which tools Claude discovers and revises descriptions for tools that fail to turn up when they should.